**Q: To compare results with and without a Claude Code skill, how do I disable it for the "without" run?**

It depends on where the skill comes from. For a personal or project skill, set it to `"off"` in the `skillOverrides` setting, where each key is a skill name:

```json
{
  "skillOverrides": {
    "deploy": "off"
  }
}
```

For a skill supplied by a plugin, use `claude plugin eval`, which repeats every run with no plugin loaded and so produces the baseline for you. Note that `skillOverrides` has no effect on skills from plugins installed from a marketplace. Whichever route applies, both halves of the comparison need a fresh session so that earlier context doesn't skew the result.